**Desktop control on Claude Platform on AWS**

Running on Claude Platform on AWS does not earn the exception that Amazon Bedrock has for the earlier computer use tool. Claude Fable 5.2 rejects `computer_20251124` there, as it and Claude Mythos 5.2 do on every platform apart from Bedrock. Neither model accepts `computer_20250124` anywhere. The form that both take wherever computer use is offered is the computer toolset:

```json
{"tools": [{"type": "computer_toolset_20260801"}]}
```